No pagination cursor is ever handed back by `GET /v1/organizations/federation_rules/{federation_rule_id}/workspaces` in the Claude API: `next_page` stays `null` on every response. A follow-up request therefore has nothing to pass along. The optional query parameter that would receive such an opaque cursor string is `page`, and on List Federation Rule Workspaces it is accepted but has no effect on what is returned.